A workspace-per-customer layout is enforced differently depending on the cloud platform. Claude Platform on AWS lets IAM (identity and access management) policies that name a workspace's Amazon Resource Name (ARN) restrict each IAM principal to one customer's workspace. A Claude Console session still covers the whole organization, and some Console pages bypass IAM checks. On Claude Models on Google Cloud (Anthropic managed), the separation between customers depends on your application sending the right workspace ID.